`created_at.lt`, the upper bound of a polling window on the Compliance API Activity Feed on Claude Platform, is hazardous when it sits near the current time. Late-indexed activities are dropped silently and for good, since no later window can recover them after `created_at.gte`, the lower bound, has moved past. The 1-minute queryability figure is the documented indexing lag, not a soft recommendation, and Security posture activities can take longer.